**Q: Any concrete example of Claude Tag clearing one of its own review flags without being asked?**

Anthropic's August 28, 2026 post "How Anthropic employees use Claude Tag" gives one from a newsletter review. Claude Tag, the product that brings Claude into chat tools like Slack, was working in Anthropic's marketing legal review channel, where it examines marketing assets first. It flagged three key items in the newsletter. Just minutes later, unprompted, it resolved one of the three after finding the information it needed in internal documents. Product counsel Molly Villagra, who created the channel, then asked Claude Tag to make that kind of verification its default in future reviews.